Seventy to eighty percent of capacity (70-80%) is the recommended planning level for a sprint, with the remainder left as buffer because the team will get interrupts during the sprint. The advice is the first of four tips given by the `/sprint-planning` skill, which Anthropic includes in the product-management plugin of its GitHub repository anthropics/knowledge-work-plugins.